**I set `workflows` to `null`, so why are workflows still on?**

In Claude Managed Agents (beta), `null` doesn't mean "off." Within a `multiagent_20261001` block, `null` puts a member back to its default, and the default for `workflows` is enabled. Your update therefore left dynamic workflows, the feature that lets the agent write a workflow and start runs, switched on.

To turn it off, send the disabled type explicitly in an `agents.update()`:

```json
{
  "multiagent": {
    "type": "multiagent_20261001",
    "workflows": {"type": "disabled"}
  }
}
```

Once you send `workflows: {"type": "disabled"}`, the feature stays off until a later update turns it on again. Sessions that already exist copied the setting at creation, so they aren't changed by this update.